A new IP specialist will be reading triage memos daily and wants to know where to find things, starting with whether a deadline to sue is running. Memos from the infringement-triage skill in the ip-legal plugin of Anthropic's claude-for-legal repository follow a single template in all modes, with six headings: Posture and scope, Factor analysis, Defenses and thresholds, What cuts which way — summary, Recommended next steps, and Citation verification.

Her deadline question is answered under Posture and scope. That part records the party posture (senior or accused), the right at issue (trademark, copyright, patent or trade secret), the jurisdiction, the legal framework applied with the governing test and statute cited, the statute of limitations or laches status, and the exhibits or evidence reviewed. The memo as a whole identifies factors and flags, and it is labeled as not a finding.